A team lead at an organization under HIPAA set a tool to ask for permission. He notices that when a teammate's Claude Code mod calls it, no prompt appears, and he suspects something is broken.

Nothing is broken. The `hipaa-default` mod holds mod and hook calls only to what an administrator blocked or denied, and everything outside its rules passes untouched. A tool set to ask runs for a mod or a hook with nobody asked. To have the call refused, the tool needs a block or a deny rule in managed settings.

The mod also shows no card and calls nothing on `$`, the object through which mods make calls such as `$.tool.call`. Where one of its hooks fails, that hook's `.catch` refuses and passes the same callers as the rule, so a failure does not let refused callers through.